Before starting an overnight job that drafts materials estimates from construction bid documents, a contractor's developer wants to know the bill. The run on Claude Fable 5.2 should send 3 million tokens and get half a million back.

Claude Fable 5.2 charges $8 per million tokens (MTok) of base input and $40 / MTok of output, in USD. That makes $24 plus $20, or $44 without caching.

If the bids share a long opening, storing it in the prompt cache brings in three more rates. Writing that prefix costs $10 / MTok for the 5-minute cache or $16 / MTok for the 1-hour cache. Reading it back, a cache hit or refresh, costs $0.20 / MTok.

Claude Mythos 5.2 carries these same five prices, but it has limited availability: only organizations verified through Anthropic's verification programs can use it.